Impel, which builds vertical AI solutions for automotive dealers and OEMs, ran into a training problem that began with its own success, according to Anthropic's case study. Its product and engineering teams adopted Claude Code and became, in the team's words, "10x engineers." Features then shipped faster than Impel's 150-plus customer-facing reps could learn to sell and support them.